**Q: Does Anthropic's Small Business plugin show what its content planning output actually looks like?**

Yes. The content-strategy skill in Anthropic's Small Business plugin, kept in the GitHub repository anthropics/knowledge-work-plugins, includes a worked reference example titled "Example: Retail boutique — 18 months of data". The sample business is a vintage clothing boutique whose owner asks, "What should I push this month?" The skill answers with a content brief, a short plan for which products to promote and how, built from the shop's sales history. In the sample, that history shows vintage leather jackets as the bestseller at 27% of revenue and 90s band tees as the rising category. The file is `small-business/skills/content-strategy/reference/examples/retail-boutique-example.md`.